**`null` on a `multiagent` entry restores its default**

`null` assigned to one setting inside an agent's `multiagent` block means "reset to the default" in Claude Managed Agents (beta). It does not mean "off". The result depends on what the default is, and for `workflows`, the setting that governs dynamic workflows, the default is on. This Python update therefore enables dynamic workflows on an existing agent:

```python
client.beta.agents.update(
    agent.id,
    multiagent={"type": "multiagent_20261001", "workflows": None},
)
```

Python writes `null` as `None`. Applied to `multiagent` itself, the same value clears the whole block.